**`auto` denials are final for the call**

`auto`, the Claude Managed Agents permission policy in which the server evaluates each tool call, closes the matter when it rates a call high-risk. The tool does not run. A client that tries to override the decision with `user.tool_confirmation`, the event normally used to approve paused calls, is rejected with a 400. What the denial does not do is interrupt the session: there is no pause and no termination, and the agent continues after receiving an error tool result.